A teaching assistant named Tomás maintains a small C++ tool for online lectures. He wants a console line when sharing begins and another when it ends.

The Windows Meeting SDK guide in the Zoom plugin (anthropics/knowledge-work-plugins) does this with a listener, a class whose methods the SDK calls when events happen. Its `ShareEventListener` inherits `IMeetingShareCtrlEvent` and overrides `onSharingStatus`:

```cpp
class ShareEventListener : public IMeetingShareCtrlEvent {
    void onSharingStatus(SharingStatus status, unsigned int userId) override {
        if (status == Sharing_Self_Send_Begin) {
            std::cout << "[SHARE] User " << userId << " started sharing" << std::endl;
        } else if (status == Sharing_Self_Send_End) {
            std::cout << "[SHARE] User " << userId << " stopped sharing" << std::endl;
        }
    }
};
```

The status value decides the message. `Sharing_Self_Send_Begin` produces the "started sharing" line, and `Sharing_Self_Send_End` produces "stopped sharing". Both lines include the user ID passed to the callback, and any other status prints nothing.